Railway, the developer cloud provider listed in the Claude Marketplace, offers isolated environments under the heading "Preview every change". Developers can spin one up for a pull request, for staging, or for an experiment. Each of these environments has its own variables, according to Railway's listing, and is isolated from the others.